**Data that lands in your storage under a zero retention arrangement**

Anthropic not storing data doesn't always mean the data is stored nowhere. Under one beta Claude API arrangement, Sealed Safety Data is delivered to the customer's own storage, and "not stored" refers only to Anthropic's side. Two more limits come with it: the feature eligibility tables speak only for `api.anthropic.com` when they rate features for this arrangement, and it applies from the point when your setup takes effect. The arrangement is Enterprise Frontier Safeguards ZDR, written EFS ZDR.